Fifty cents buys a million batched input tokens and $2.50 buys a million batched output tokens on the pricier of the two Haiku models in Claude's Message Batches API price table. Those figures are double the long-prompt rate of Claude Haiku 5.5 ($0.25 input, $1.25 output, for prompts over 100,000 tokens) and ten times its short-prompt rate ($0.05 input, $0.25 output, for prompts up to 100,000 tokens). The model with the $0.50 and $2.50 rates is Claude Haiku 4.5.